**Rigor (R) criteria**

Rigor, the R bucket of the evaluation rubrics in Anthropic's k12-teacher-skills repository, evaluates whether an AI-generated classroom output maintains grade-level cognitive demand. Its criteria are designed to catch any downward drift in the intellectual work students are asked to do. The evals README names three specific checks: grade-level access for all students, critical thinking demanded, and student agency.